Provisioning scripts hold an expected set of rate limit overrides for every Claude workspace, and an audit confirms that the live settings agree with it. An override is a limit value stored on a workspace, as opposed to one inherited from the organization. The check needs a list of just those stored values, each marked with `source` equal to `{"type": "workspace"}`. That is the default response of the Rate Limits API's workspace endpoint, which is called with Admin API credentials. Keys scoped to a single workspace don't work for it.